A moving company replaced its old quote-estimating assistant with a redesigned one. The developer has been marking retired assistants by noting "do not use" in a wiki, and he wants his cleanup job to retire them on the platform and log when that happened.

In Claude Managed Agents, the call for this is archive. The Java SDK exposes it as `client.beta().agents().archive`, which takes the ID of the agent, the persistent object holding model, system prompt and tools. It returns an object whose `archivedAt()` reports when the agent was archived. That value is optional, so the code has to unwrap it before logging it; `orElseThrow()` is one way:

```java
var archived = client.beta().agents().archive(agent.id());
System.out.println("Archived at: " + archived.archivedAt().orElseThrow());
```

The cleanup job can run these two lines for each stored agent ID it wants to retire.